**Self-test: true or false about Claude Opus 4.8 and nearby releases**

**1. The 1M token context window of Claude Opus 4.8 was limited to the Claude API.**
False. At the May 28, 2026 launch, `claude-opus-4-8` had it by default on Amazon Bedrock, Google Cloud and Microsoft Foundry as well as the Claude API. Output was capped at 128k tokens.

**2. Claude Opus 4.8 dropped some tools that Claude Opus 4.7 had.**
False. It launched as Anthropic's most capable model with the same tools and platform features as Claude Opus 4.7. Computer use, the advisor tool and task budgets each supported it from May 28, 2026.

**3. A screenshot measuring 2,400 by 1,500 pixels fell within its high-resolution image limit.**
True. Claude Opus 4.8 accepted high-resolution input up to 2,576 pixels on the long edge, matching Claude Opus 4.7, and the long edge here is 2,400.

**4. All Claude Code users were switched to fast mode by default.**
False. The May 28, 2026 default of fast mode on Claude Opus 4.8 applied to Max plan users. Separately, Auto mode was extended to more Claude Code users for long-running tasks.

**5. Workflows in Claude Code were a research preview.**
True. Released on May 28, 2026, they let users define multistep agentic plans and run them.

**6. The web search tool's SEC filing improvement was part of the Claude Opus 4.8 launch.**
False. It came ten days earlier, on May 18, 2026. The richer filing data helped financial research agents, earnings analysis and due-diligence workflows rest on cited primary sources.